An operations engineer named Diego has AWS credentials in his shell and wants to test editing a stored note from a terminal before writing application code. He is unsure which headers to send and how to sign the request.

For the beta Update a Memory endpoint on Amazon Bedrock, which edits a text document in a memory store, curl can sign the call with AWS Signature Version 4 (SigV4). `--aws-sigv4 "aws:amz:$AWS_REGION:bedrock"` turns on signing, `--user` carries the access key ID and secret access key, and the `x-amz-security-token` header carries the session token. The call also sends `Content-Type: application/json`, `anthropic-version: 2026-10-21` and `anthropic-beta: managed-agents-2026-04-01`:

```bash
curl https://bedrock.$AWS_REGION.amazonaws.com/anthropic/v1/memory_stores/$MEMORY_STORE_ID/memories/$MEMORY_ID \
    -H 'Content-Type: application/json' \
    -H 'anthropic-version: 2026-10-21' \
    -H 'anthropic-beta: managed-agents-2026-04-01' \
    --aws-sigv4 "aws:amz:$AWS_REGION:bedrock" \
    --user "$AWS_ACCESS_KEY_ID:$AWS_SECRET_ACCESS_KEY" \
    -H "x-amz-security-token: $AWS_SESSION_TOKEN" \
    -d '{}'
```

Diego replaces the empty body with `content`, `path` or both to make a change.